"Standing results" is a summary section that the math-proof plugin's siege skill requires of its judge from round ESC_ROUND on. It lists, each with its locator, every PROVED ledger line of three kinds: a theorem about the problem in general (all parameters), an exact reformulation or reduction of the [GOAL] claim to a named simpler or classical statement, or a complete solution of a natural special case. An entry is never dropped; it is marked 'not on the current line' instead. If the goal is not reached, the final document is built around these entries.